While reviewing a pull request for a podcast show-notes generator, a maintainer notices a swap from `web_search_20250305` to `web_search_20260209`. The project's Claude API traffic has so far used only tools that qualify for no-retention handling, and she asks whether the newer one still does.

By default it does not. On Claude Platform, web search and web fetch versions from `_20260209` onward perform dynamic filtering of results, and that filtering depends internally on code execution, which makes them ineligible for Zero Data Retention (ZDR) out of the box.

One added field lets the project keep the newer version:

```json
{
  "type": "web_search_20260209",
  "name": "web_search",
  "allowed_callers": ["direct"]
}
```

With `"allowed_callers": ["direct"]`, only Claude itself can call the tool. The internal code execution step is skipped, dynamic filtering is turned off, and the tool can be used with ZDR.